Members of a running club chat with a training-plan assistant built on the Claude API in TypeScript. Its developer wants each request to say which member it belongs to, and so far he has pasted a home-made tag into the message text.

User profiles cover this case. They are a non-beta feature of the Claude API TypeScript SDK, reached through `client.userProfiles`. He makes a profile with `client.userProfiles.create(...)`, fetches one by id with `client.userProfiles.retrieve(id)`, and lists them with `client.userProfiles.list()`. The id returned for a profile goes on the message request as `user_profile_id`:

```typescript
const response = await client.messages.create({
  model: "claude-opus-5-6",
  max_tokens: 16000,
  user_profile_id: profileId, // id returned by client.userProfiles.create(...)
  messages: [{ role: "user", content: "Plan my long run for Sunday." }],
});
```

Both the profile calls and the message call use the regular, non-beta namespaces.